`.credentials.json` is a file in which Claude Code can hold your saved login. Copying a saved login such as this file to another machine is one cause to check when Claude Code keeps showing `Login expired`. The fix is to run `/login` separately on each machine. After that, don't copy the saved login between machines again.